**Trying two continuations from turn six**

To compare two follow-up questions, a developer using Claude Mythos 5.1 resends turns one through six exactly as stored and appends a different seventh turn in each request. Both requests keep the earlier thinking, since the Claude API's preserved-thinking check sees the same history before every block. Pasting those thinking blocks into a freshly assembled conversation would not work, because reasoning cannot be moved to a new conversation; that case has to start from a summary. The arrangement that retains reasoning is a branch with unchanged history up to the fork.